**Q: Pasted the `ChatBot` class from Anthropic's customer support agent guide into `chatbot.py`, and Python says `MODEL` isn't defined. Where is it supposed to come from?**

It comes from `config.py`, where the guide sets the Claude model name:

```python
MODEL = "claude-opus-5-6"
```

The import appears only as a comment at the top of the guide's `chatbot.py` listing, so a straight paste leaves it inactive. Add it as a real line:

```python
from config import IDENTITY, TOOLS, MODEL, get_quote
```

That line brings in four names. `IDENTITY` is sent as the system prompt, `TOOLS` is the list of tool definitions, `MODEL` is the model used for each request, and `get_quote` is the function that your code runs when Claude requests a quote. Check that `config.py` defines all four.